**A coworker told me the Twilio plugin for Claude is just an SMS helper. We need phone calls and WhatsApp too, so I assume it won't be much use to us?**

Your coworker is mistaken, because SMS is only one of the topics. The Twilio plugin's listing on the Claude marketplace says you can ask how to send SMS, WhatsApp, RCS or Twilio Email, and how to make and receive calls, so both of your needs are named. You can also ask how to build voice AI agents, how to verify users with OTP (one-time passwords), and how to register for A2P 10DLC (application-to-person messaging over 10-digit long codes) and toll-free messaging. For these questions, the listing says, Claude finds the right API, parameters and code samples.